Fast mode on Claude Platform raises output speed: it delivers up to 2.5 times more output tokens per second. Two conditions apply. It works only with supported models, and it is charged at premium pricing. The 2.5 times figure is an upper bound on the gain in output tokens per second.